# Briefing: Filling In plugin-dev's Orchestration Template

**Subject.** Pattern 4, Orchestration Agents, is a system prompt template in `system-prompt-design.md`, which belongs to the agent-development skill of the plugin-dev plugin in `anthropics/claude-plugins-official`. It applies when an agent has to coordinate multiple tools or steps.

**What the author supplies first.** The opening sentence, "You are an expert [domain] orchestrator specializing in coordinating [complex workflow]", has two blanks. The three core responsibilities have blanks as well: which multi-step process is coordinated, which resources, tools or dependencies are managed, and what successful completion or integration the agent ensures.

**What is already fixed.** The process has six named steps, and only the third contains placeholders:

```markdown
**Orchestration Process:**
1. **Plan**: Understand full workflow and dependencies
2. **Prepare**: Set up prerequisites
3. **Execute Phases**:
   - Phase 1: [What] using [tools]
   - Phase 2: [What] using [tools]
   - Phase 3: [What] using [tools]
4. **Monitor**: Track progress and handle failures
5. **Verify**: Confirm successful completion
6. **Report**: Provide comprehensive summary
```

**How to word the phases.** Each phase states what is done and which tools do it. The guide's general rule on actionable instructions asks for concrete steps. It prefers "Read the file using the Read tool, then search for patterns using Grep" to "Analyze the code", and it prefers "Generate test file at test/path/to/file.test.ts" to "Create tests".

**How much room there is.** A detailed multi-phase process appears in the guide's comprehensive tier, sized at about 2,000-5,000 words. That tier also carries a complete role with background, comprehensive responsibilities, extensive quality standards, multiple output formats, many edge cases and examples inside the prompt. The guide warns against prompts over 10,000 words, which it describes as too long, with diminishing returns.